Written directions for a particular job can be stored in a folder so that Claude has them available and follows them at the right moment. The full text gets read only when the task at hand needs it, and otherwise Claude leaves it unread. A folder of instructions that works this way in Claude is called a skill.